No browser action executes on Anthropic's side when Claude works with webpages through `browser_toolset_20260801`, and Anthropic keeps page content no further than standard API handling does. The browser session, downloads, and uploaded files remain in the developer's environment, because the developer's application runs every call. A tool arranged this way is called client-side, and Claude's browser use tool belongs to that category.